Runners, cyclists, triathletes, HYROX competitors and strength athletes who want coaching help from Claude are the audience for one plugin in the Claude marketplace on claude.com. That plugin is athletedata, and its listing presents it as an AI fitness coach that works inside Claude for each of those five kinds of athlete.